# How to handle an `InputRequiredResult` in an MCP 2026-07-28 client

These steps apply to a Model Context Protocol (MCP) client that implements protocol version 2026-07-28. An `InputRequiredResult` is the server's signal that it needs additional input before completing a request.

1. **Determine the result type.** Read `resultType` first. A server on an earlier protocol version does not send the field, and the client MUST then treat it as `"complete"`. In TypeScript:

   ```ts
   const type = result.resultType ?? "complete";
   ```

   The value `"input_required"` is the one that appears on `InputRequiredResult` examples.

2. **Parse with the right optionality.** Only the string `resultType` is a required property. `inputRequests` (type `InputRequests`), `requestState` (a string) and `_meta` (type `ResultMetaObject`) are optional, with the rule that at least one of `inputRequests` or `requestState` MUST be present. Tolerate unknown keys, since the interface declares `[key: string]: unknown`.

3. **Check both payload fields.** Finding one does not mean the other is absent. A single result can have `"resultType": "input_required"`, an `inputRequests` map holding an `elicitation/create` request and a `sampling/createMessage` request, and also `"requestState": "eyJsb2NhdGlvbiI6Ik5ldyBZb3JrIn0"`.

4. **Fulfill each entry of `inputRequests`.** The map contains server-initiated requests under identifiers that the server chose.

5. **Build an `InputResponses` map.** Store the client's result for each request under the key that the request had. A request listed as `github_login` is answered under `github_login`, and one listed as `capital_of_france` is answered under `capital_of_france`.

Request parameters such as `GetPromptRequestParams`, used by `prompts/get`, include optional `inputResponses` and `requestState` fields.